**Everything we own lives in Google Cloud, and our SaaS product calls Claude on Vertex AI. What has to exist outside Google before requests can name a customer?**

You need an organization to hold the user profiles, the records that register each end customer, because Vertex AI doesn't have the `/v1/user_profiles` endpoints. A Claude API organization works, and so does an organization on Claude Platform on AWS. Create the profiles there, then link your Google Cloud project to that organization. The link must come first: make it before any Vertex AI request carries a profile ID.

Don't read too much into a call that goes through afterward. A successful Vertex AI response doesn't confirm that the ID matches a profile. The linking steps are at `https://platform.claude.com/docs/en/manage-claude/user-profiles/platforms.md`.